**We're about to enable skill scanning in Claude Desktop on 3P. I assume it will rewrite every skill our users already have?**

It won't. On Claude Desktop third-party (3P) deployments, a scan that ends in **Pass** or **Caution** changes some characters in the text files of a skill or plugin, such as line endings and curly quotes. A skill or plugin that was saved before you turned scanning on stays as it is until the user saves it again. Two things are left alone even after a scan: file names don't change, and neither do the files that the scan skips, such as PNG and JPEG images, PDFs, and dependency lock files like `package-lock.json`.